**Caching chat history without managing markers**

In a multi-turn Claude API conversation, each request should read the earlier turns from the prompt cache. Doing this by hand means marking the last content block of the latest turn on every request:

```python
messages[-1].content[-1].cache_control = {"type": "ephemeral"}
```

That bookkeeping can be dropped by setting `cache_control` once at the top level of the request, which makes the system do the same placement as the history grows. This is automatic caching, and where the model and platform support it, it is the option to start with for conversations.